**`Format24bppRgb` byte order for Zoom Video SDK frames**

A `Format24bppRgb` bitmap receives converted Zoom Video SDK frames in BGR order, which the Zoom plugin's WinForms guide notes is the bitmap format. Each pixel takes three bytes beginning at `y * stride + x * 3`. Blue is stored at offset 0, green at offset 1 and red at offset 2, through `rgbPtr`, the pointer to the locked bitmap memory.

```cpp
// Write BGR (bitmap format)
rgbPtr[y * stride + x * 3 + 0] = (byte)B;
rgbPtr[y * stride + x * 3 + 1] = (byte)G;
rgbPtr[y * stride + x * 3 + 2] = (byte)R;
```